**I'm new to prompt caching on the Claude API. How should I lay out my prompt so the reusable parts actually get cached?**

Lead with the material that doesn't change: tool definitions, system instructions, background context and examples. Then attach the `cache_control` parameter to the block where that reusable material ends. A marker set on an individual block this way is called an explicit cache breakpoint, and the cached prefix runs from the start of the prompt through it.

```json
{
  "model": "claude-opus-5-6",
  "max_tokens": 1024,
  "system": [
    {
      "type": "text",
      "text": "You are a helpful assistant.",
      "cache_control": { "type": "ephemeral" }
    }
  ],
  "messages": [{ "role": "user", "content": "What are the key terms?" }]
}
```

This short system prompt only shows the shape. A real prefix must reach the model's minimum cacheable length.